`option.WithDebugLog(nil)`, `option.WithMiddleware` and `option.WithHTTPClient` all come from the `option` package of the Anthropic Go SDK, and each has a separate job. The first can help while debugging. The second adds request middleware. The third replaces the default `http.Client` with another one. This client uses two of them:

```go
client := anthropic.NewClient(
	option.WithDebugLog(nil),
	option.WithHTTPClient(&http.Client{}),
)
```